**Q: Do I have to finish all my cleanup before archiving a memory store? I'm worried I'll be stuck with leftovers forever.**

You won't be stuck. Archiving a Claude Managed Agents memory store (the public beta feature for text documents that persist across sessions) leaves reading and removal open. Through the API you can still read its memories, delete them, redact past memory versions (the immutable snapshots of each change), and delete the whole store.

What must happen beforehand is any writing. After archiving, memories can't be created or updated, the store can't be updated or attached to new sessions, and there is no unarchive. Correct a note's wording first if you want to keep it; removing a note can wait.